**Twenty minutes after I created a dream in Claude Managed Agents, it still isn't done. Is it stuck? I expected the create call to return the cleaned-up memory.**

Probably not stuck. A dream, the research preview job that reorganizes a memory store using past session transcripts, runs asynchronously. Expect minutes to a few hours, with the number of input transcripts driving the duration. The create call only gives you the dream resource. To follow progress, retrieve it by ID until it leaves `pending` and `running`. With the Python SDK, where `dream` is what `client.beta.dreams.create` returned:

```python
import time

while dream.status in ("pending", "running"):
    time.sleep(10)
    dream = client.beta.dreams.retrieve(dream.id)
    print(f"status={dream.status} input_tokens={dream.usage.input_tokens}")
```

Each pass prints the current status and the input tokens consumed so far.